An IT program manager is wary of giving a new AI tool to thousands of employees at once. He wants to know how large a trial another big employer ran, and who carried the work into individual departments.

Advantage Solutions, a North American retail solutions provider with 60,000 frontline teammates, validated Claude through a 150-person executive-led pilot before scaling to thousands of users across the company, according to Anthropic's case study. The pilot followed an enterprise AI diagnostic in Q1 2026.

Department-level work came from business unit champions, employees who build Claude solutions for their own functions. Advantage activated more than 50 of them across finance, retail merchandising and other functions. This network began emerging across the pilot after the executive team and then the next layer of senior leaders had completed Claude training.